Claude Team plans include Claude API credits calculated per seat: $20 USD for each Standard seat and $100 USD for each Premium seat. The amounts for all seats are pooled into one monthly balance, and that balance is capped at $500 USD. Discounted Team plans, namely Nonprofit and Scientists, receive the same per-seat amounts as regular Team plans.